**Briefing: how a founder's app and a Claude Managed Agents agent call each other**

The interview guide of launch-your-agent, Anthropic's Claude Code skill for building on Claude Managed Agents (CMA), describes several paths between an agent and the founder's own product. They differ in who initiates.

**The app starts a run.** When work should follow an event, such as a customer signing up, a PR opening or an email arriving, the founder's app calls the CMA API from its own webhook handler. It either creates a session or calls `deployments/run`.

**CMA notifies the app.** CMA webhooks point the opposite way: they tell the app about session lifecycle.

**The agent triggers something in the app.** This need maps to a custom tool. The tool is defined with an `input_schema`, the founder's side carries out the action, and the app sends back `user.custom_tool_result`. A custom tool is different from a custom skill, which the guide uses for a repeatable house format or procedure such as a report template, a triage checklist or a brand voice. A small skill is authored right away, while a larger one is outlined in NEXT-DIRECTIONS, the plan of later versions.

**Runs that need no event from the app.** Q5 of the interview, on cadence, has two other answers besides event-driven runs. "When I ask" maps to plain sessions, a create call plus a kickoff that starts the work, which the guide considers fine for v0 (the first version) and for testing. A recurring time such as nightly or weekly maps to a scheduled deployment, configured with a cron `expression`, an IANA `timezone`, and `initial_events` holding the kickoff. The guide recommends firing such a deployment through the manual `run` endpoint before relying on the cron.